# Troubleshooting: an environment variable is empty inside a Claude Code hook

**Symptom.** A script works in your shell, but when Claude Code runs it as a command hook on a lifecycle event, a variable it relies on is unset.

**Cause.** Hook processes do inherit the parent environment, but Claude Code takes certain variables out first. Find your variable among the cases below.

**The name begins with `OTEL_`.** Claude Code removes the `OTEL_*` exporter variables from a hook's environment. If your aim was to relate what the hook did to Claude Code's telemetry, use the `prompt_id` field from the hook's JSON input. It is a UUID for the user prompt being processed and matches the `prompt.id` attribute on OpenTelemetry events. This Python hook writes it to a log:

```python
import json, sys

data = json.load(sys.stdin)
with open("/tmp/hook.log", "a") as log:
    log.write(f"{data.get('prompt_id')} {data['hook_event_name']}\n")
```

Expect `None` for events that fire before the first user input, because `prompt_id` is absent until then.

**The variable is `CLAUDE_CODE_OAUTH_TOKEN`.** This one is removed as well. Hooks that belong to some official Anthropic plugins can obtain it as `ANTHROPIC_AUTH_TOKEN`.

**The variable is something else.** See whether `CLAUDE_CODE_SUBPROCESS_ENV_SCRUB` is set to `1`. With that setting, most hooks run without the variables that the environment scrub removes.

**An Anthropic credential is gone.** In a session that gets the HIPAA configuration, Claude Code additionally clears Anthropic credentials from the environment that the hook receives.

**Nothing above applies.** These cases are examples of what Claude Code removes and not a complete inventory. Have the hook write the names of its environment variables to a file, then compare that list with your shell's.